**The `system` parameter when computer use is enabled**

Your `system` parameter is still respected in a Claude API request that includes the computer use tool; it is used in building a combined system prompt. The other ingredient is a computer use-specific prompt that the API generates. It resembles the tool use system prompt but begins differently:

> You have access to a set of functions you can use to answer the user's question. This includes access to a sandboxed computing environment. You do NOT currently have the ability to inspect files or interact with external resources, except by invoking the below functions.